After upgrading her travel-booking backend, Mei opened her tracing dashboard and found her own operations listed but nothing for the calls to Claude. The backend is written in C# and uses version 0.8.0 of `Anthropic.Foundry`, the Foundry package of the Anthropic C# SDK.

One registration step is missing. Version 0.8.0, released on 2026-10-14, added native OpenTelemetry tracing to the client, and an application received the SDK's spans (the records of individual operations within a trace) by adding a source to its tracer provider, the OpenTelemetry component that collects spans. The source to add was:

```
com.anthropic.sdk.csharp*
```

The trailing asterisk is part of the value. Mei should add this source where her backend configures its tracer provider, and also check that tracing has not been disabled through `OpenTelemetry = false` or `ANTHROPIC_OPEN_TELEMETRY=false`.